A health reporter in Austin is writing about Texans who could be helped by established treatments but are never flagged for them. She needs a figure for how many people that is, and she needs to say whose figure it is.

Anthropic's case study on Qualified Health and the University of Texas System supplies one. It says that an estimated 4–6 million patients in Texas qualify for evidence-based interventions each year and never get identified. The stated results are preventable deaths, avoidable complications and growing strain on the healthcare system. The same case study says that almost every Texas county experiences some critical physician shortage, and that the information needed to spot at-risk patients is buried in fragmented clinical data no human could reasonably review at scale. The reporter should present the 4–6 million range as an estimate and attribute it to that case study.